A real-estate listings site switched its photo-tagging agent to a short list of allowed hosts, and a teammate now wants to add a small vendor's domain. She assumes that internal addresses remain blocked whatever is on the list. The site runs Claude Managed Agents (beta) with the `cma-sandboxes` Helm chart on GKE with Dataplane V2, where `egress.mode` is `fqdnGke` and sandboxes connect only to port 443 on hosts in `egress.fqdnGke.hosts`.

Her assumption describes the default mode, which blocks private ranges, the cloud metadata server, and `egress.clusterCIDRs`. The `fqdnGke` mode keeps no list of blocked ranges. Whatever address a listed name resolves to is allowed. The vendor's domain therefore belongs on the list only if the team trusts that host's DNS.

A second gap remains even with a carefully chosen list: a sandbox in `fqdnGke` mode is still able to send data out inside DNS lookups.